An application that answers tool calls only once can stop too early. In a beta request to `Model.CLAUDE_OPUS_5_6` through the Anthropic Java SDK, Claude can request further tools after receiving results, so hand-written code repeats the exchange. On every repetition it streams the response content and keeps the blocks that are tool calls. The repetition ends when the response's stop reason no longer matches `BetaStopReason.TOOL_USE`.

```java
// response is a BetaMessage
while (response.stopReason().map(BetaStopReason.TOOL_USE::equals).orElse(false)) {
    response.content().stream()
        .flatMap(contentBlock -> contentBlock.toolUse().stream())
        .forEach(toolUseBlock -> IO.println(toolUseBlock.name()));

    // Run those tools and append the results to createParamsBuilder here.
    response = client.beta().messages().create(createParamsBuilder.build());
}
```